**Questions and answers on the Prisma plugin for Claude Code**

*Does the plugin use a local server or a hosted one?*
It sets up both. The Prisma plugin configures a local MCP (Model Context Protocol) server, run via `npx prisma mcp`, together with a remote server hosted at mcp.prisma.io. According to its listing in the Claude plugin marketplace, having the two offers flexibility across local development and cloud workflows.

*What are its key capabilities?*
The listing names five: creating and configuring databases; executing queries and analyzing results; managing schema migrations; handling backups and connection strings; and opening Prisma Studio, which is used to browse data.

*How does a user reach those capabilities?*
After installation, the user writes natural language prompts about their Postgres databases. The listing's examples line up with the capabilities. "Set up this project with a new database in us-east-1" asks for a new database, while "Create a new database from the most recent backup" draws on backup handling. "Check my migration status and create a new user preferences table" concerns migrations, and "Open Prisma Studio and show me the data in my users table" asks for the data browser.

*What is claimed about security and compliance?*
The marketplace listing states that the Prisma MCP integration supports enterprise-grade security with OAuth. It also names four regulations and standards with which it says the integration is compliant: GDPR, HIPAA, ISO 27001 and SOC 2.